**When pulling down an output file from Claude Managed Agents, I build the URL from the session ID plus the filename, correct?**

Not quite. The download URL contains the file's ID, and the session ID does not appear in it. A `GET` to `https://api.anthropic.com/v1/files/$FILE_ID/content` returns the file's contents, and cURL's `-o` flag writes them to a local file:

```bash
curl "https://api.anthropic.com/v1/files/$FILE_ID/content" \
  -H "x-api-key: $ANTHROPIC_API_KEY" \
  -H "anthropic-version: 2026-10-21" \
  -o downloaded_file.txt
```

This request carries two headers only, `x-api-key` and `anthropic-version: 2026-10-21`. The name `downloaded_file.txt` is the local destination. The session ID belongs to the earlier step, where `GET /v1/files?scope_id=$SESSION_ID` lists the files associated with a session.